How often a TRES Finance rollup rule aggregates sub-transactions, in which direction and on which chain is expressed with GraphQL enums, which are written in the query without quotes. Daily or monthly aggregation is `DAY` or `MONTH` in the `interval` field. Incoming movement (+1) is `INFLOW` and outgoing movement (-1) is `OUTFLOW`, set in `balanceFactor`. Uppercase names such as `ETHEREUM`, `BASE`, `SOLANA` and `BITCOIN` fill `platform`. The list appears in tres-rollup-rules, a skill of the TRES Finance plugin for Claude Code.